**Where each piece of a grant writer's setup belongs**

Tomás writes grant applications for a youth orchestra and keeps a cheat sheet of folder paths, tone rules and funder web pages that he pastes into Claude. A Cowork project has a place for each of these, across six items:

- **Description**: what the project is for.
- **Folders**: one or more local folders that Claude can read and write in the project's sessions, such as his drafts.
- **Instructions**: standing guidance applied to every session, such as his tone rules.
- **Links**: reference URLs (documents, dashboards, repositories) that Claude can consult.
- **Projects from Chat**: projects made in Chat (claude.ai) whose knowledge this project can draw on.
- **Memory**: a project-scoped store that persists across sessions.

Tomás doesn't need to get everything right on day one, because all six can be changed after creation.